At a property management company, Luis is exposing an MCP server over HTTP that many signed-in building managers will call. He wants to know who is calling at the moment the server object is built, so that it can be put together for that one person.

Version 2 of the MCP TypeScript SDK supports this through the server factory, the function that creates an `McpServer` and registers its tools, resources and prompts. Behind `createMcpHandler`, the factory runs once per HTTP request and receives the request context as its argument. Taking `authInfo` from that context lets it build an instance for one authenticated caller:

```typescript
createMcpHandler(({ authInfo }) => ...)
```

The mcp-builder skill's Node/TypeScript v2 guide describes this for `createMcpHandler` specifically. As with any v2 factory, Luis's function must return a new `McpServer` from every call rather than one shared instance.